**Return values of the simulated tools for unknown IDs**

`get_customer_info`, `get_order_details` and `cancel_order`, the simulated Python tool functions in the Claude Cookbook customer service agent recipe (April 3, 2024, Claude API), raise no error when given an ID they don't know. `get_customer_info` returns the string "Customer not found" and `get_order_details` returns "Order not found". `cancel_order` returns `False` for an unknown order and `True` for a known one:

```python
def cancel_order(order_id):
    # Simulated order cancellation
    if order_id in ["O1", "O2"]:
        return True
    else:
        return False
```